**Three dashboards wanted for our Claude app on Microsoft Foundry: one for slowness and failures, one for digging through individual calls, one for spend. Which tools?**

Standard Azure services cover each of them for Claude in Microsoft Foundry:

- **Slowness and failures:** Azure Monitor, which tracks latency and error rates as well as API usage.
- **Digging through calls:** Azure Log Analytics, where you query and analyze the request/response logs.
- **Spend:** Cost Management, which both monitors the costs tied to Claude usage and forecasts them.

Monitoring follows the same Azure patterns as other workloads, and the logging services are configured inside your own Azure subscription. Anthropic suggests logging activity on a rolling basis of at least 30 days.